**I'm new to the Admin API. Which endpoint shows the rate limits for one workspace, and why does it return so little?**

Call `/v1/organizations/workspaces/{workspace_id}/rate_limits`, the workspace endpoint of Claude's Rate Limits API. Its default output is short because it contains only overrides, the limit values configured on that particular workspace. Values that the workspace simply takes from the organization are left out.

To include them, add `include_inherited=true`. The Python SDK form, using an Admin API key, is:

```python
import anthropic

client = anthropic.Anthropic()

rate_limits = client.organization.workspaces.rate_limits.list(
    "wrkspc_01JwQvzr7rXLA5AGx3HKfFUJ",
    include_inherited=True,
)
```

Each limit's `source` then identifies its origin: `{"type": "workspace"}` marks an override, and `{"type": "organization"}` marks an inherited value.